Sam, a backend developer, is refactoring a service with Claude Code in the terminal when usage runs out. Sam knows the account has a free refill but can't find any way to claim it from the command line or from the IDE.

That's expected. The refill is a Claude limit reset, given occasionally to eligible plans, and its "Reset for free" button isn't currently offered in Claude Code, whether in a terminal or an IDE. Sam should switch to Claude in a browser, Claude Desktop, or the mobile apps, open Settings > Usage, click "Reset for free" under Limit resets, and confirm. Usage limits are shared across the whole Claude account, so whatever the reset restores also counts in Claude Code, and Sam can go back to the refactor in the terminal afterward.